A solar installer's quoting agent lets Claude's script fetch roof measurements. The developer computes the measurements, sends them back with the full conversation history, and the Claude API rejects the request.

The continuation lacked the container ID. Programmatic tool calling (code execution tool `code_execution_20260120` or later) runs in the same containers as code execution. Every request gets a new container unless it passes the ID from an earlier response's `container` field. Reuse is normally a choice made to keep state, but it is required while a programmatic call is waiting for its result. With the Python SDK:

```python
response = client.messages.create(
    model="claude-opus-5-6",
    max_tokens=4096,
    container="container_xyz789",
    messages=messages,
    tools=tools,
)
```

Here `messages` is the history plus a user message containing only `tool_result` blocks, and `tools` is the original array, including the code execution tool. The ID comes from the paused response.